**Prompt caching a PDF: the shape of the block**

Prompt caching improves performance when the Claude API receives repeated queries about one document. For a PDF, it is enabled with `cache_control` on the `document` content block of a Messages API request. The key is a sibling of `source`, at the same level as the block's `type`.

```python
{
    "type": "document",
    "source": {
        "type": "base64",
        "media_type": "application/pdf",
        "data": pdf_data,
    },
    "cache_control": {"type": "ephemeral"},
}
```

In this Python dictionary, `pdf_data` is the base64-encoded PDF string.